**Presenting the API key and the body type**

An IT administrator at a school district, Devika, has her API key in an environment variable and a JSON snippet ready. She wants to edit a saved secret for the library catalog service, but she doesn't know how to present the key or label the snippet.

Her target is the Claude API's beta Update Bundle Credential endpoint, which changes a secret that a Claude Tag Bundle holds for an outside service. Its documented curl example authenticates with a bearer header and declares a JSON body:

```bash
-H 'Content-Type: application/json' \
-H "Authorization: Bearer $ANTHROPIC_API_KEY"
```

The `Authorization` line uses double quotes so that the shell fills in `$ANTHROPIC_API_KEY`. The example also sends `anthropic-version: 2026-10-21` and `anthropic-beta: experimental-claude-tag-2026-10-21`. Among the endpoint's possible HTTP 403 error codes are `api_key_scope_missing` and `organization_level_scoped_api_key_required`, which appear in `error.details.error_code` in the response body.